During code review at an event-ticketing company, a teammate flags a line in the provisioning script. It stores a third-party token as a vault credential and passes the request body, held in `$body`, with `<<<"$body"`.

The reviewer is right. That construct is a here-string, and it can put the body in a temp file, token included. On `beta:vaults:credentials create` in the Anthropic CLI, `ant`, the required `auth` field holds the secret, and such bodies go through `printf`:

```sh
printf '%s' "$body" | ant beta:vaults:credentials create ...
```

Here `...` stands for the command's other flags, which `--help` lists. Pipes into `ant` are normally discouraged because it waits at most 10 ms for stdin and may proceed without the body. In this case, where the secret sits in a required field, a missed body makes `ant` stop and send nothing. Vaults are a beta resource.